**Design note: tracking the lifecycle of a message batch**

Our TypeScript service submits work to the Claude Message Batches API, which runs Messages API requests asynchronously, through `@anthropic-ai/sdk`. This note records how the service follows a batch after creation. Below, `client` is an `Anthropic` instance and `messageBatch` is the object returned when the batch was created.

**State.** The service stores the batch `id` and its creation time. Current state is always fetched from the API and read from `processing_status`.

**Waiting.** A background worker calls `client.messages.batches.retrieve(messageBatch.id)` once every 60 seconds. It treats `"ended"` as the signal to stop polling and begin collecting output.

```typescript
let batch = await client.messages.batches.retrieve(messageBatch.id);
while (batch.processing_status !== "ended") {
  await new Promise((resolve) => setTimeout(resolve, 60_000));
  batch = await client.messages.batches.retrieve(messageBatch.id);
}
```

**Stopping early.** Operators sometimes notice a wrong prompt after submission, so the admin panel has a cancel button wired to this call:

```typescript
const cancelled = await client.messages.batches.cancel(messageBatch.id);
console.log(`Status: ${cancelled.processing_status}`); // "canceling"
```

The batch comes back with `processing_status` set to `"canceling"`. The panel displays that word as returned, because it describes a cancellation in progress and differs from `"ended"`.

**Retention.** Batch results stay available for 29 days after creation. Since the clock runs from creation, the stored creation time is what we use to compute the deadline. The worker copies results into our database as soon as a batch ends, and an alert fires for any batch still uncollected as day 29 approaches.